FRiP (fraction of reads in peaks) and TSS (transcription start site) enrichment are two ATAC-seq signal metrics rated in the bio-research plugin's nf-core/atacseq 2.1.2 reference (anthropics/knowledge-work-plugins). FRiP is good above 30%, acceptable at 15-30% and poor below 15%. TSS enrichment is good above 6, acceptable at 4-6 and poor below 4. The reference adds that fragment sizes should show nucleosomal periodicity, at about 50 bp for nucleosome-free fragments and about 200 bp for mono-nucleosome fragments.